**My Claude Code output sometimes goes weird for no reason I can see. What do experienced founders check first?**

Jack Stettner, CTO of the YC startup Ambral, points to contradictions in the prompt. In Anthropic's November 2025 article on startups building with Claude Code, he said: "When I've seen output that was unexpected or low quality, it's generally due to a contradiction that I have in a prompt somewhere." His advice to founders is to manage context deliberately. That means choosing carefully what information goes into a system prompt and when to start a new conversation, "because you don't want to cloud your context." The diagnosis comes from his own experience as Ambral's sole engineer.